A plugin that reaches a Claude Enterprise organization by Git synchronization shows up on the Compliance API Activity Feed only as a stored version, under `claude_plugin_version_created`, the event used for any version being stored. The creation event is skipped for it. Plugins that originate from an upload, whether by Plugins API call or in claude.ai, or from an accepted request to publish do emit `claude_plugin_created`. Uploading a further version to a plugin that already exists is signaled by `claude_plugin_updated`.